Refreshing, in the Sign in with Claude beta, means that your app receives a new ID token while the user doesn't have to go back to Claude. The app does it with a refresh token, which it gets by turning on **Offline access** and requesting the `offline_access` scope. That token belongs to a sign-in connection. Two parties can end the connection: you, as the app's developer, and the user.